A client asks Ingrid, outside counsel, to go through the agreement for an AI tool it plans to buy. Opening a file for the job, she has to say what kind of work it is and how carefully it should be handled, and she wants to know the choices.

The intake run by `/ai-governance-legal:matter-workspace new <slug>`, in the ai-governance-legal plugin of Anthropic's claude-for-legal repository, offers set options for both; the slug is the matter's short name. The matter types for this plugin are:

```
use case (internal) | vendor AI review | AIA | regulatory change | policy project | other
```

The confidentiality levels are:

```
standard | heightened | clean-team
```

Choosing heightened prompts extra care in cross-matter settings. Ingrid's job fits vendor AI review, and she picks whichever of the three confidentiality levels applies to the engagement.